A client that reads both the session-level stream (the primary thread) and a subagent's thread in Claude Managed Agents (beta) may see one of its own responses twice. This applies to permission answers sent as `user.tool_confirmation` and to custom tool results sent as `user.custom_tool_result`. The two copies can differ in `id`, so pairing on that field can fail. The fields that identify them as the same response are `type` and `tool_use_id` (or `custom_tool_use_id`).